Turning a resource URI into usable data in a Python Model Context Protocol (MCP) client takes four steps: send the request, pick out the first returned item, parse it if it is JSON text, and fall back to plain text for anything else. With `json` and pydantic's `AnyUrl` imported, those steps look like this:

```python
async def read_resource(self, uri: str) -> Any:
    result = await self.session().read_resource(AnyUrl(uri))
    resource = result.contents[0]

    if isinstance(resource, types.TextResourceContents):
        if resource.mimeType == "application/json":
            return json.loads(resource.text)

    return resource.text
```

This async method, which you implement on the client, is named `read_resource`.